# Files In, Files Out: How Data Crosses a Managed Agents Session Boundary

Data moves through a Claude Managed Agents session in two directions, and the Python SDK handles both with calls under the `client.beta` namespace. A session is a run of an agent that already exists, inside an environment that already exists.

**Inbound.** An input file is first uploaded, then mounted. `client.beta.files.upload` takes a file object opened in binary mode, and the object it returns carries the identifier `file.id`. Mounting happens at session creation, where an entry in the `resources` list pairs that identifier with the path at which the file appears.

```python
with open("data.csv", "rb") as f:
    file = client.beta.files.upload(file=f)

session = client.beta.sessions.create(
    agent={"type": "agent", "id": agent.id, "version": agent.version},
    environment_id=environment.id,
    async_tools={"type": "enabled"},
    resources=[{"type": "file", "file_id": file.id, "mount_path": "/data.csv"}],
)
```

**Outbound.** Whatever the agent writes to `/mnt/session/outputs/` during the session can be found afterward by listing files scoped to the session's ID. This call passes the beta identifier `managed-agents-2026-04-01`, and its entries arrive in `files.data`.

```python
files = client.beta.files.list(
    scope_id=session.id,
    betas=["managed-agents-2026-04-01"],
)
outputs = [f for f in files.data if f.downloadable]
```

The two directions meet in that list. Scoping by `session.id` returns the agent's outputs together with the files that were mounted, so `data.csv` from the first snippet shows up there too. The `downloadable` field is what download code checks: entries where `f.downloadable` is false are skipped, as the comprehension above does.